**What does the Anthropic SDK trace when I use Managed Agents?**

*I send events to a Managed Agents session from my backend. If I turn on OpenTelemetry in the SDK, do those calls appear in my traces?*

Yes. With Managed Agents, SDK tracing records the requests that your own code sends, and events sent to a session are one example. The Anthropic SDK emits a span for each request within your application, and your OpenTelemetry exporter forwards it to your observability platform. To nest those spans under your backend's spans, call the SDK from inside one of your own spans. SDK tracing lists Managed Agents as available, with all models, on the Claude API, Claude Platform on AWS, and Claude Models on Google Cloud (Anthropic managed).